**Getting alerted when a user hits the token cap in Claude Desktop on 3P**

An admin can learn that the `inferenceMaxTokensPerWindow` limit (each user's input and output tokens per window) has stopped Claude by watching the organization's collector. The affected device reports it there, as long as `otlpEndpoint` is configured and `otlpDesktopLogLevel` is anything other than `off`. The collector can then raise an alert. The name to match when building that alert is `custom3p_token_limit_reached`.